**I assumed @ import paths in CLAUDE.md start from wherever I launch Claude Code. Is that right? And can an imported file import others?**

The first assumption is wrong. In CLAUDE.md, Claude Code's persistent instruction file, a relative `@` path is resolved from the file that contains the import, and your working directory plays no part. If `docs/git-instructions.md` itself contains `@branching.md`, that points to `docs/branching.md`.

Nested imports do work. A file you import can import further files, and those can import more, recursively. The chain has a maximum depth of four hops, so keep any file you need within four import steps.